The GoDaddy plugin for Claude has four tools whose names start with `add_store_`:

- `add_store_collection_products`
- `add_store_product_media`
- `add_store_product_to_collections`
- `add_store_variant_attribute_values`

These are its tools for adding to a store catalog. Two of the names pair products with collections, one refers to product media, and one refers to variant attribute values. Managing a GoDaddy store from chat is among the plugin's listed uses.